Why does a range look different after you save it to a Claude organization's IP allowlist? Through the beta Admin API, a submitted `2001:DB8:0:0::/48` reads back as `2001:db8::/48`, a submitted `203.0.113.5/24` as `203.0.113.0/24`, and a lone `203.0.113.5` as `203.0.113.5/32`. The API normalizes each range, which matters when you compare its list with your own. Turning the allowlist on or off leaves the list's version the same, and identical lists always match on it, because `ip_ranges_version` depends only on the ranges.